"has reached its monthly code review spending cap" is wording that can appear in the "⚠️ Code review skipped" comment Claude posts on a pull request for Claude Code's Code Review feature. It means the monthly spend limit for Code Review was reached. Reviews resume at the start of the next billing period. To get them sooner, ask an Owner to raise the limit.